# Design note: growing the orchestration mode example into a real harness

**Context.** Anthropic's orchestration mode example for the Claude API (described here in its Python form, running `claude-opus-5-6`) builds a session-level mode in which the model delegates substantive tasks to parallel subagents by default. It is kept small on purpose. Real workloads typically call for three additions: sandboxed orchestration scripts, durable journaling and budget enforcement. This note covers what is kept and the first two additions.

**What stays the same.** Four patterns move to production unchanged:

- *Mode reminders:* mid-conversation system messages, on models and platforms that support them, that announce the mode, refresh it every several turns and mark its end.
- *Standing consent in the tool description:* the orchestration tool's description says that, while the mode is on, the model should author and run a workflow for every substantive task without asking first.
- *Journaling:* subagent runs pass through a journal that stores their results.
- *A verification wave:* a second round of subagents that tries to refute the first round's results.

Only the execution substrate beneath these patterns has to become more robust.

**Change 1: programs in place of lists.** The example's Workflow tool takes nothing richer than a flat list of subtask strings. A production design lets the model write a short orchestration program, one that can branch, loop and perform reduce steps, and executes that program in an isolated interpreter.

**Change 2: a stronger journal store.** In the example, the journal is a local JSON file. Its production replacement has two requirements: its contents must survive a process restart, and it must remain safe when writers on different machines write to it concurrently. The journaling pattern is retained, and the storage under it is swapped.